`CrashLoopBackOff` on a Claude Code self-hosted runner pod in a Kubernetes Deployment doesn't prove that the runner can't start. A runner that drains often, meaning it finishes its sessions and exits normally, can show this status too, so read its output before drawing a conclusion. The kubelet by default waits longer on each restart, up to a ceiling, which is the growing wait a runner needs when it keeps exiting right after starting. Self-hosted environments are in public beta on Team and Enterprise plans.